Suppose someone wants enhanced chat features for talking with Claude and also wants to call Claude models from an application. That combination takes two separate actions: signing up for a paid Claude plan for the chat side, and setting up Claude Console access for the API side. The Console provides the API keys. API usage is billed separately from the subscription, though Max, Ultra, and Team plans include monthly Claude API credits.